Each time Claude Desktop updates, Greg's Windows users stop seeing sign-in prompts for remote servers, and brand-new servers are refused. Greg, a security administrator at a retailer, has been editing folder-based allow rules by hand after every release.

The blocked programs are Claude Desktop's sign-in helpers for SSH remote sessions with the OpenSSH client:

* `claude-ssh-askpass.exe`
* `claude-ssh-broker.exe`
* `claude-ssh-proxy.exe`

Their folder changes with each update, which is why his path rules keep breaking. If Windows refuses to start the helpers, `ssh` can't show its prompts, and it refuses a host whose key isn't on record.

Greg replaces the folder rules in his application control policy with a rule that allows the three programs by their publisher, `Anthropic, PBC`. He lets the rule match any product name and any file version.